A customer reports that one part of a Claude Managed Agents session behaved oddly, and the support developer has only two IDs from the ticket: one for a thread and one for an attached resource. Scrolling through every trace would take hours.

The OpenTelemetry spans for Sessions API requests, named `anthropic.sessions.<method>`, can be filtered on both. Besides the session attributes, they have two string attributes. `anthropic.session.thread.id` is the ID of the session thread that the method acts on. `anthropic.session.resource.id` is the ID of the session resource that the method acts on, or of the new resource for `anthropic.sessions.resources.add`.

Spans from the Anthropic SDK carry more. The SDK versions of `anthropic.sessions.<method>`, and of the Message Batches API spans `anthropic.messages.batches.<method>`, also have the attributes that every SDK span for a request has.